Each usage tier on the Claude API has its own requests-per-minute (RPM) limit for token counting, the free endpoint (`messages/count_tokens`) that estimates a message's input tokens:

| Usage tier | Token counting RPM |
| --- | --- |
| Start | 5,000 |
| Build | 10,000 |
| Scale | 20,000 |

Every tier allows twice as many requests as the one before it. These numbers cover token counting only, since message creation is limited separately.